**Questions and answers: preserved thinking with Claude Models on Google Cloud**

*What does the feature govern?*
When your code returns thinking blocks from earlier turns, preserved thinking determines which of them Claude can use to build on its prior reasoning.

*Google Cloud has two offerings. Do they cover different models?*
No. Claude Models on Google Cloud (Anthropic managed) and Claude Models on Google Cloud (Google managed) have preserved thinking for the same nine models: Claude Fable 5.2, Claude Mythos 5.2, Claude Fable 5.1, Claude Mythos 5.1, Claude Opus 5.6, Claude Opus 5.5, Claude Sonnet 5.6, Claude Sonnet 5.5, and Claude Haiku 5.5.

*Where do they differ, then?*
They differ in the APIs. The Anthropic managed offering has the feature in the Messages API and in Managed Agents, for all nine models, exactly as the Claude API does. The Google managed offering has it listed for the Messages API alone.

*Which other platforms match the Google managed offering?*
Amazon Bedrock (bedrock-runtime) and Microsoft Foundry (hosted on Anthropic) match it: nine models, Messages API only.

*I need preserved thinking in Managed Agents. What are my choices?*
Three platforms list it there: the Claude API, Claude Models on Google Cloud (Anthropic managed), and Claude Platform on AWS. Amazon Bedrock, Amazon Bedrock (bedrock-runtime), the Google managed offering, and both Microsoft Foundry hostings list it only for the Messages API.

*Do I have to opt in?*
You don't. For a model that has preserved thinking, such as Claude Opus 5.6, it is always on, whether the request comes through the Messages API or through Managed Agents.